The "Next Steps" list closes the example summary for Step 4 (operations and statistics) of the clinical-trial-protocol skill in Anthropic's anthropics/life-sciences repository. It sets out five actions in order, ending with submission to the IRB (Institutional Review Board):

```
Next Steps:
  1. Proceed to Step 5 to concatenate all sections into final protocol
  2. Review complete protocol after Step 5
  3. Validate sample size calculation with biostatistician
  4. Submit to FDA for Pre-Submission meeting (if applicable)
  5. Submit to IRB for approval
```